**`claude-lock.json` turned up in a diff I'm reviewing. What am I looking at?**

That is the lockfile `ant apply` (CLI 1.30.0 or later) writes to record the Claude API resources it created from files. At the top level are `"version": 1` and an `origin` object holding `base_url` (such as `https://api.anthropic.com`), `organization_id` and `workspace_id` (a `wrkspc_...` value), which identify where the resources live.

Under `resources`, each entry is keyed by file path. An agent's entry looks like this:

```json
"./agents/summarizer.md": {
  "kind": "agent",
  "id": "agent_011CYm1BLqPXpQRk5khsSXrs",
  "version": "1",
  "hash": "d23251c8d99b3613a64f3f8d87f5fad4",
  "stamp": "1"
}
```

The `id` is the value you use to start a session with that agent. Later runs rely on the entry to update the existing agent, so the file belongs in the commit.